At the top of a script for a crop-rotation planner sits a lookup table that maps each beta resource to a header string. The developer updates it by hand and passes the matching value on every call.

For the `ant` CLI, the Claude API's command-line tool, that table can go. Resources in beta, including agents, sessions, deployments and environments, live in the `beta:` namespace, and each command there sends the appropriate `anthropic-beta` header for its resource automatically. This call is complete as written:

```bash
ant beta:agents retrieve --agent-id agent_01...
```

A `--beta <header>` flag does exist, with a narrow purpose: it overrides the default header. Opting into a different schema version is one reason to use it. Without such a reason, the planner's script should leave the flag off and let the CLI pick the header.